**Q: Max number of tools with `strict: true` in one Claude API request? Model is Sonnet 5.6.**

256. A request to Claude Sonnet 5.6 or Claude Opus 5.6 can have up to 256 strict tools. A strict tool is one whose definition sets `strict: true`, the structured-outputs feature that holds the tool's inputs to its schema:

```json
{
  "name": "search_database",
  "description": "Call this when the user asks about a stored record",
  "strict": true,
  "input_schema": {
    "type": "object",
    "properties": {"query": {"type": "string"}},
    "required": ["query"],
    "additionalProperties": false
  }
}
```

The count is per request, and the figure of 256 is specific to those two models. Each strict schema must also follow the structured-outputs rules, such as `additionalProperties: false` on every object.